An escape-room design helper on Claude Fable 5.1 compacts old brainstorming through the Claude API (beta) and keeps the latest puzzle discussion. Its developer has sent the follow-up request and needs to write the assertion.

With `thinking.block_binding.prefix_mismatch_behavior` set to `"error"` (beta header `thinking-binding-controls-2026-08-01`), the request has two telling outcomes. A pass is a 200 response whose `input_transformations` array is empty: no thinking block was dropped, and none failed the prefix check, which compares thinking with the conversation that produced it. The assertion covers both the status and the array.

A fail is a 400 error saying the block is bound to a different conversation. Its message begins with the path of the first block that failed, so printing it in the test log shows where to start looking. Every step must run on a model that performs the check.